**Getting a plugin or connector in front of people inside Claude**

A developer who wants people to find a plugin or connector while browsing inside Claude doesn't have to join a partner program first. A paid Claude plan is enough to submit, and the submission then passes through a check by Anthropic before it becomes a listing. The catalog where these listings appear is called the directory, which Anthropic runs at claude.ai/directory.